**Q: What happens during the pilot stage of Anthropic's Claude Cowork rollout plan?**

The Pilot phase covers Months 2-3 in Anthropic's guide "Deploying Claude across your organization." Two or three champion teams, the early adopters identified in Month 1, run real workflows in Claude Cowork and are measured against defined evaluation criteria. They have weekly check-ins and demo their wins to adjacent teams. The target is for champions to reach Levels 2 and 3 of the guide's adoption levels, which means building their own skills and then scheduling them. Three signs are expected: measurable time savings, champions building and scheduling custom skills, and pull from other teams.